Anyone who wants to run Claude Gateway on Google Cloud with Agent Platform (formerly Vertex AI) as the upstream has a published starting point to work from. That starting point is a set of reference deployment artifacts, and it comes with a caveat: the files are a working example, not a supported production deployment, so users are expected to adapt them to their own environment. The artifacts are kept in the anthropics/claude-code repository on GitHub, under the directory `examples/gateway/gcp`.